Web access can stay off while an agent still has an MCP toolset. In Claude Managed Agents (beta header `managed-agents-2026-04-01`), an agent such as `"name": "MCP Agent"` with `"model": "claude-opus-5-6"` does this with two items in `tools`:

```json
"tools": [
  {
    "type": "agent_toolset_20260401",
    "default_config": { "permission_policy": { "type": "auto" } },
    "configs": [
      { "name": "web_fetch", "enabled": false },
      { "name": "web_search", "enabled": false }
    ]
  },
  { "type": "mcp_toolset", "mcp_server_name": "my-tools" }
]
```

Set `enabled` to true on a web tool only if the job needs the web. Because the policy is `auto`, a call may wait for confirmation; deny it if nobody is watching, and don't approve all paused calls. The web switches and the policy both sit in the `agent_toolset_20260401` entry.